More than 500 characters of raw output counts as substantial enough to keep as a plan when a Claude Agent SDK agent in plan mode (`permission_mode="plan"`) leaves out the requested `<plan>` XML tags. Anything at or below that length is not used. The threshold avoids saving an empty plan file, yet partial information survives. In the Claude Cookbook's Python chief of staff notebook, this rule is the full content fallback.